Planning next quarter's on-call rota, the manager of a three-person team behind a parking-payment app asks what changes if they run their Claude agent's backend in-house. A teammate assumes updates will arrive on their own, as with any managed product.

With self-hosted Claude Managed Agents, they won't. The team runs and secures three things: the server (`cma-server`), its database, and the sandboxes where the agent's tools execute. Each new release is also theirs to install. The rota therefore needs an owner for upgrades, and someone accountable for the security of all three pieces.

If that is more than three people can carry, the other options shrink the list. Self-hosted sandboxes leave the service with Anthropic, so the team hosts only the tool workspaces. Cloud sandboxes, the default, have Anthropic host the sandboxes, the service, and the model.